**If Claude sends a click outside my screenshot, I just clamp it to the nearest edge. Any problem with that?**

Yes: the clamped click hits a spot that Claude never chose. A driver for the beta computer toolset in the Claude SDKs should refuse the point with a `ToolError` that states the bounds. Claude reads the message and can send a corrected call. In Python:

```python
from anthropic.tools import ToolError

SCREENSHOT_SIZE = (1280, 720)

def check_point(coordinate: list[int]) -> None:
    x, y = coordinate
    width, height = SCREENSHOT_SIZE
    if not (0 <= x < width and 0 <= y < height):
        raise ToolError(f"[{x}, {y}] is outside the {width}x{height} screenshot")
```

TypeScript drivers import `ToolError` from `@anthropic-ai/sdk/helpers/beta/toolsets` and `throw new ToolError(...)` with the same kind of message. Run the check before converting the point to display pixels.